An integration hub generates one tool per endpoint of every service a customer links, adding them as the conversation proceeds. After a very large import, its Messages API request returns a 400 error with `error.details.error_code` set to `available_tools_limit_exceeded`.

Claude Platform's inline tool definitions (the `inline-tools-2026-09-15` beta, on models such as `claude-opus-5-6`) let `tool_addition` blocks in system messages carry full definitions, within four limits. The error appears when any one is exceeded:

- After any message, more than 10,000 deferred tools are available.
- After any message, more than 10,000 tools defined after the first user message are available.
- Definitions sent after the first user message and still available after any message total over 4 MB (4,194,304 bytes).
- The rendered tool text is larger than 4 MB (4,194,304 bytes).

The hub's developer should check both tool counts and both sizes against these figures.